**Where to try out Claude, as of July 2024**

Someone who wants to experiment with Claude has a pair of places to start, going by one test question in Anthropic's Claude Cookbook RAG (retrieval augmented generation) guide from July 2, 2024. The question's reference answer, the response treated as correct during evaluation, counted exactly two options and did not include API calls made by following the Quickstart guide. The first option was claude.ai, and the second was the web Console.